`get_by_body_system` retrieves ICD-10-PCS procedure codes for a specific anatomical system. It is a tool of Claude's ICD-10 connector, and it selects codes by the body system character, which is usually the second character of the code. For example, "0" stands for the Central Nervous System and "D" stands for Gastrointestinal.